**Timeline: one daily run of a Zoom user-provisioning job**

This sequence traces the example code in "Backend Automation with Server-to-Server OAuth", a use-case guide in the partner-built Zoom plugin for Claude.

**Before the run.** In the guide's production setup, docker-compose defines a `redis` service on the image `redis:7-alpine` and an `automation-service` that depends on it. The automation service receives `ZOOM_ACCOUNT_ID`, `ZOOM_CLIENT_ID`, `ZOOM_CLIENT_SECRET` and `REDIS_URL=redis://redis:6379` as environment variables.

**The trigger.** A cron job scheduled with `'0 0 * * *'` fires once a day to sync users.

**The cache lookup.** The job calls the helper `getZoomToken()`, which asks Redis for the key `zoom_s2s_token`. If a token is there, it is returned and no new one is requested.

**The cache miss.** When the key is absent, the helper requests a fresh token from Zoom and stores it.

```javascript
await client.setex('zoom_s2s_token', response.data.expires_in - 10, token);
```

**The HR fetch.** With a token in hand, the job calls `getNewUsersFromHR()` to get the list of new users.

**The creation loop.** For each person, the job sends a POST to `https://api.zoom.us/v2/users` with the token in a Bearer `Authorization` header. The body sets `action: 'create'` and includes a `user_info` object with `email`, `type: 1`, `first_name` and `last_name`.

**After the run.** The cached token remains in Redis until its time to live runs out, 10 seconds ahead of the token's actual expiration. The next call to `getZoomToken()` after that point finds nothing and requests a new token.